**Code review: porting an agent to Claude Mythos 5.2 on Amazon Bedrock**

The pull request moves a long-running research agent from the first-party Claude API to Claude Mythos 5.2 on Amazon Bedrock. Its description says: "Compaction is in beta on Bedrock, so the agent's context handling carries over unchanged." The reviewer left four comments, all of which apply equally to Claude Fable 5.2.

**1. Compaction.** The beta status describes Bedrock in general. Anthropic's docs do not list Claude Mythos 5.2 or Claude Fable 5.2 on Bedrock for on-demand compaction, background compaction or keep-tail compaction. The tool runner compaction helper is missing from the listing as well. The agent uses that helper today, so please do not count on it after the move.

**2. Changing tools partway through.** The agent adds a tool once the research phase ends. Mid-conversation tool changes are another feature for which the docs list neither model on Bedrock. Fallback credit is in the same position, so take it out of the assumptions for this deployment.

**3. Driving the team's own browser.** The agent relies on the SDK classes that connect browser use to a browser we run ourselves. Those classes, and the ones that connect computer use to your own desktop, are not listed for either model on Bedrock.

**4. How to proceed.** Code written for Bedrock needs each feature's availability checked before the work starts, and the same goes for Vertex AI, Microsoft Foundry and Claude Platform on AWS. Where a feature is not supported, the choices are the first-party Claude API or a different approach. Please update the description to say, feature by feature, which choice this agent makes.